**Giving background commands more time in unattended Claude Code runs**

To let a background Bash or PowerShell command run past 30 minutes without touching foreground timeouts, set `BASH_DEFAULT_BACKGROUND_TIMEOUT_MS` higher than `1800000` (Claude Code v2.1.336 or later). Going beyond 2 hours needs the maximum lifted too, through `BASH_MAX_TIMEOUT_MS` higher than `7200000`. A `-p` run whose prompt is passed as text defaults to 10 minutes; lift that with `BASH_DEFAULT_TIMEOUT_MS` higher than `600000`. All values are milliseconds. Increasing `BASH_MAX_TIMEOUT_MS` or `BASH_DEFAULT_TIMEOUT_MS` also alters foreground timeouts.

```bash
# 3-hour default and maximum
export BASH_DEFAULT_BACKGROUND_TIMEOUT_MS=10800000
export BASH_MAX_TIMEOUT_MS=10800000
```